A contractor already spends her day in Claude Code and doesn't want to switch tools for a new client whose app lives on Base44. Her colleague on the same job prefers working in claude.ai. Both wonder whether their existing assistants can work on the app from where they are.

The base44-remote-dev skill in the Base44 plugin for Claude addresses this. It is for developing a Base44 app remotely from one's own coding agent by connecting that agent to the Base44 sandbox. The listing names the supported agents as Claude Code, claude.ai, or any MCP client, so both the contractor and her colleague are covered, as would be a teammate using a different client that speaks MCP. Cloud agents make the connection over MCP. In each case the agent is the developer's own, and the Base44 sandbox is what it connects to.